Every afternoon, Marcus approves the same staging deploy that Claude Code was stopped from running, and it keeps getting stopped. He assumed that one approval would stick.

He has been approving on the **Recently blocked** tab of `/permissions`, which lists actions blocked by auto mode, the mode in which a classifier reviews tool calls instead of prompting him. Approving there doesn't add a permission rule. In auto mode the retried action also goes through the check again, so it can be blocked again.

To let the action through from now on, Marcus adds an `allow` rule. He describes it in prose under `autoMode.allow`, usually in `~/.claude/settings.json`, and includes `"$defaults"` to keep the built-in rules:

```json
{
  "autoMode": {
    "allow": [
      "$defaults",
      "Deploying `my-app` to staging is allowed"
    ]
  }
}
```

Then he asks Claude to retry so that the classifier checks the call again.